**Token efficiency of programmatic tool calling: three mechanisms**

Token savings in programmatic tool calling, the Claude API feature where Claude's code invokes tools in a code execution container (`code_execution_20260120` or later), have three origins:

1. Tool results stay out of Claude's context, and only the final code output enters it.
2. Filtering, aggregation and other transformations happen in code, consuming no model tokens.
3. Several calls within one code execution carry less overhead than separate model turns.

As a rough scale, calling 10 tools directly takes about 10 times the tokens of calling them programmatically and returning a summary.